Card work in a Qonto business account, where Claude can manage debit, virtual, and flash cards after the account is connected, has four tools with "card" in their names: `create_card`, `change_card_status`, `get_card_iframe_url`, and `create_card_request`. They are part of the tool list for Qonto MCP, the connection provided by the Qonto plugin in the Claude marketplace.